**My local session list accepted a two-day-old `page` token without complaint, so Compliance API tokens never go stale, right?**

Acceptance doesn't make it safe. On the local session list, an older `page` token is still accepted, but it is re-evaluated against the current retention boundary and can skip sessions. Complete a list walk, meaning one pass through the pages, within 24 hours. The local session messages endpoint is stricter: a walk's `page` tokens expire 24 hours after its first page. There you either finish or resume inside that window, or start over by sending the request without the `page` parameter.